**Q: I assumed Claude skims a skill and pulls out only the relevant bits, so I pasted a long style manual straight into SKILL.md. Any downside?**

There is, since Claude doesn't skim that file. Each time a custom skill loads, Claude reads `SKILL.md` in full, including the parts the current task never touches.

Anything lengthy that's needed only some of the time does better in its own file, with `SKILL.md` pointing to it. Claude opens such a file only when a step calls for it. The skill stays quick to load, and more of the conversation remains for your actual task. Your style manual could become `references/voice-and-tone.md`, named in the step that deals with wording.